**Q: My reads are single-end. Every column in the nf-core/rnaseq samplesheet is mandatory, so I can't use this format, right?**

That's mistaken: only three of the four columns are required. As the nextflow-development skill in Anthropic's Bio-Research plugin describes it for version 3.22.2, the samplesheet is a CSV file like this:

```csv
sample,fastq_1,fastq_2,strandedness
CONTROL_REP1,/path/to/ctrl1_R1.fq.gz,/path/to/ctrl1_R2.fq.gz,auto
```

The required columns are `sample` (alphanumeric, with underscores allowed), `fastq_1` (the absolute path to the R1 file) and `strandedness`. The `fastq_2` column, the absolute path to the R2 file, is optional. For single-end data, leave `fastq_2` empty.